**Q: We have credits and everyone has a seat in Claude for Government, so I thought we were done. Yet no one can send a message and Readiness lists "Assign a model to your seat tier". What gives?**

Credits and seats don't help while this check is unfinished. It means no seat tier in your organization meets both conditions at once: allowing a usable model, and having usage limits high enough for one request. Without such a tier, nobody can send a message.

As organization owner, you fix it on the **Seat tiers** page by adding a model or by raising the tier's limits. Despite the check's name, low limits can be the cause. For a tier you can't edit, Anthropic clears the check.